The encryption key actions and the account-scoped telemetry destination actions on Claude Platform on AWS are filtered out when `aws-external-anthropic:*` is allowed only on one workspace ARN. Such an IAM role keeps two related abilities. Through `UpdateWorkspace`, it can attach an encryption key that is already registered to its own workspace. Given a telemetry destination's ID, it can add its own workspace to that destination or take the workspace off it.